An operations analyst at a health insurer wonders why Claude never points him toward add-ons that might fit his work. His company runs a HIPAA-ready Claude Enterprise plan with the HIPAA configuration applied to Claude Code (local mode) and Claude Cowork (local mode).

Two separate features are involved. Claude's suggestions of connectors to add (connectors link Claude to other tools) are not available at all while the HIPAA configuration is applied. Claude's suggestions of skills and plugins can be restored: they are off until an Owner turns on the setting named Skills, found in Organization settings > Plugins & skills under the "Policy" tab. Skill and plugin suggestions fall outside Anthropic's Business Associate Agreement (BAA), so the Owner would be enabling a feature that is not covered.